`https://github.com/anthropics/anthropic-sdk-python/blob/main/MIGRATION.md` is the address of the Anthropic Python SDK's upgrade guide for going from 0.x to 1.x. The guide covers the breaking changes and gives before and after code for them. It also states the new minimum Python version and the command that performs the upgrade. As the repository's own guide, it is the authoritative change list for this major-version move.